On its own, SDK tracing gives a Claude developer OpenTelemetry traces of Messages API requests and Sessions API requests made with the Anthropic SDK. Two finer levels of detail are left out: the individual model runs within a request, and the turns of Managed Agents. API tracing is what records those two, so they appear once API tracing is set up, either alone or together with SDK tracing.